**Worked example: an overtime premium with an attendance bonus**

This example follows the back-pay scaffold of wage-hour-qa, a skill in the employment-legal plugin of Anthropic's claude-for-legal repository. The figures are hypothetical and cover only the federal premium. An employee earns $20 an hour and works 50 hours in a week, 10 of them overtime (OT) hours. The employee received straight time for all 50 hours, no overtime premium, and a $100 attendance bonus for that week.

*The bonus.* The skill counts non-discretionary bonuses, attendance bonuses among them, in the FLSA regular rate, citing 29 U.S.C. §207(e)(3) and 29 C.F.R. §778.211. Dividing the bonus by total hours worked in the bonus period gives the per-hour increase: $100 ÷ 50 = $2.

*The pay posture.* Claude is told to state this assumption before computing, because the skill calls it the most common error in the computation. Straight time was already paid on the overtime hours here, so only the half-time premium is owed (29 C.F.R. §778.110(b)). Had those hours gone entirely unpaid, the multiplier would be 1.5.

*The formula.* The skill has Claude print it along with the inputs, since a wage-and-hour lawyer cannot use a number without the formula:

```
Regular rate    = (straight-time wages + non-discretionary bonuses + other non-excluded comp) ÷ total hours worked
OT premium owed = 0.5 × regular rate × OT hours    [if straight time already paid for OT hours]
                = 1.5 × regular rate × OT hours    [if OT hours were unpaid]
```

The regular rate is ($1,000 + $100 + $0) ÷ 50 = $22.

OT premium owed = 0.5 × $22 × 10 = $110 `[verify — consult wage-and-hour counsel before asserting or paying]`

That tag is required on the line where any back-pay amount appears. The skill regards the computation as specialist work and describes itself as scaffolding, not opinion.